**The `office_agents` family of values**

`office_agents` prefixes the `product_surface` of add-in sessions among Compliance API local sessions (Claude Enterprise). Claude for Microsoft 365 uses `office_agents/excel`, `office_agents/powerpoint`, `office_agents/word` and `office_agents/outlook`. The Claude add-ins for Google Docs, Google Sheets and Google Slides use `office_agents/google_docs`, `office_agents/google_sheets` and `office_agents/google_slides`. Without a suffix, the value means that the app was not recorded. Such a session could belong to either product family, and nothing else in the response settles which, so do not assume Microsoft 365.